After years of advertising only on Amazon, a vitamin seller has started listing products with Walmart. He asks whether the tool that manages his Amazon campaigns offers comparable control over ads on the new retailer.

Adspirer Retail Media Ads, a plugin on the Claude marketplace, supports Walmart Connect alongside Amazon Ads, and its listing says Walmart Connect campaigns "run the same way." The campaign type it names for Walmart is Sponsored Products, running across Walmart Marketplace. The seller gets item-level targeting, along with keyword and bid management. The budget pacing and wasted-spend controls are the same ones the plugin applies to Amazon Ads. He can carry his habits for pacing budgets and controlling waste over to the Walmart campaigns within one plugin.